**Q: I'm pretty new to the Claude Console and I've been spending long evenings in it. Am I stuck with the way it looks, or can I change the theme myself?**

You can change it yourself. The Claude Console has a color mode setting that you control from within your own Console account. Once you have logged in, open platform.claude.com/settings/general and find the setting labeled Appearance. It lets you pick System, Light, or Dark as the color mode. If a darker look is what you want for those evening sessions, select Dark there.